**Reran a plugin upload that had errored out, and now it says `plugin_name_taken`. Did I collide with myself or with someone else?**

Either is possible. From `POST /v1/organizations/plugins` in the Plugins API (Claude Enterprise organizations only), a `409` with `plugin_name_taken` says that the name is already used in that marketplace. Since your earlier attempt might have created the plugin, first find out whether that upload was stored.

The error can carry `details.plugin_id`. Upload a version to that plugin only if it is the one you meant to update, because someone else might have made it. If it is a different plugin, or if `details.plugin_id` is absent, change `name` in the manifest and upload under the new name.